**Casebook: three incomplete inputs and the required response**

Anthropic's Claude for Manufacturing plugin gives its skills common instructions for incomplete data in a file titled "Absent is not zero, and stale is not current." The three hypothetical cases here show how the work continues in each situation and what the output has to disclose.

**Case one: an export is missing for one production line.** The files for the other lines arrived. The guidance says partial data is reported as partial, so the skill reports on the lines it can see and names the line it cannot. The same holds when the missing export belongs to one system. What the guidance forbids is letting that part of the report quietly shrink.

**Case two: traceability is incomplete.** A skill is working out the suspect scope, meaning the extent of what may be affected by a problem, and it finds that no lot was recorded or no operation was stamped. The instruction is "Never narrow scope to make a number look better." The suspect scope gets wider, and the output explains why the widening was necessary.

**Case three: a custom field is absent from a NetSuite account.** Customers add fields of their own, and the guidance notes that NetSuite in particular is heavily customised from one account to the next. The absence of such a field does not count as a failure, and the skill must not hard-fail on it. It falls back and then reports what it was unable to read.

The cases differ in their effect on the result. A missing export reduces what can be reported, incomplete traceability enlarges what must be treated as suspect, and a missing custom field triggers a fallback. In all three, the output states the gap or its consequence.